Read-only access on Claude Platform on AWS includes downloading a skill's content, not only seeing which skills exist. The download route `GET /v1/skills/{id}/versions/{version}/content` is grouped with `GET /v1/skills/{id}`, `GET /v1/skills/{id}/versions` and `GET /v1/skills/{id}/versions/{version}` under the IAM action `GetSkill`. Listing at `GET /v1/skills` maps to `ListSkills`, creation at `POST /v1/skills` to `CreateSkill`, and deletion at `DELETE /v1/skills/{id}` to `DeleteSkill`. The fifth action in the set is `UpdateSkill`.